If an iOS or macOS app authenticated by App Attest must lose its Claude API access, for instance after a compromise or at retirement, the developer can invalidate the tokens already issued and stop devices from getting more. There is no undo, and all bundle IDs registered in the same app integration are cut off together. To do it, open `platform.claude.com/keys/app-integrations` in the Claude Console, find the integration's row, open its three-dot **More actions** menu, choose **Revoke**, and confirm.